**Comparing a workspace's limits with the organization's**

Capacity planning for one Anthropic workspace calls for two reports from the Claude Admin API: what applies to the organization and what applies to the workspace. Either view comes from a paginated list, and the output can be narrowed by model or by group type with the optional `model` and `group_type` arguments. In the Python SDK (releases from August 26, 2026 on), `workspaces.rate_limits.list()` gives the workspace report and `rate_limits.list()` the organization-wide one, here filtered to `claude-opus-5-6`:

```python
client.beta.organization.workspaces.rate_limits.list("wrkspc_...")
client.beta.organization.rate_limits.list(model="claude-opus-5-6")
```